A flat monthly fee pays for unlimited business-plan drafts at a small startup, so the developer needs each draft to have a ceiling on spending. The current code continues a long answer for as long as the API allows.

With Resumable Messages (Claude API beta, header `resumption-2026-10-08`), a long assistant turn pauses and returns a token that the next request sends back. One turn can pause many times. Each resuming request counts the earlier output as input, and the API bills every request that it serves, retries included.

The application should therefore set its own limit for the turn and stop there, even when `stop_details.resumption` still has the type `available`. A counter in Python is one way to do it:

```python
MAX_RESUMES = 4  # the app's own limit

may_resume = (
    resumption is not None
    and resumption.type == "available"
    and resumes < MAX_RESUMES
)
```